The Maven Bio connector supports what its Claude marketplace listing calls evidence-based analysis. Through it, Claude can search and read five kinds of documents: FDA filings, SEC filings, clinical papers, press releases and conference abstracts. The listing says this material is available in three forms, as full text, as structured sections or as extracted citations.